While designing data-entry forms, a clinical data manager named Yuki wonders whether a patient who quits taking the study tablets but keeps attending visits should be logged as a dropout. The NIH/FDA clinical trial protocol template in Anthropic's anthropics/healthcare repository treats these as different events. Section 7 says participants may discontinue the study intervention (the drug, biologic or device under test) but remain in the study for follow-up, especially for safety and efficacy endpoints, if applicable. It suggests that authors consider requiring separate documentation for intervention discontinuation and for participant discontinuation/withdrawal from the study. It also says a dedicated Case Report Form (CRF) page should capture the date and the specific underlying reason for either event. Yuki builds that dedicated page with a date field and a reason field.